**Q: Batches and Managed Agents under EFS: supported? ZDR?**

Both are partly supported, and neither is eligible for Zero Data Retention (ZDR) in a workspace on Enterprise Frontier Safeguards (EFS), which is in beta.

**Batch API:** Some organizations can't use it in an EFS workspace at all. If yours can, Anthropic stores each batch's prompts and responses outside your bucket for up to 29 days.

**Claude Managed Agents:** Sessions run in some EFS workspaces, not all of them. Anthropic stores each session's data, prompts and responses included, and EFS doesn't cover it.

Confirm what your own organization and workspace allow before you build on either feature.